Marek's team moved a project from GitHub to GitLab last year. He is puzzled that his assistant keeps printing messages about GitHub and `gh`, the GitHub CLI, when all of his merge requests go to GitLab.

The likely cause is a leftover remote. In Claude Code, `/ship` opens a pull request or merge request, and `/steward` starts a watch, meaning Claude's ongoing work, on one that is already open. Both commands treat a checkout as a GitHub one if it has a remote on github.com. Whenever a message on a GitLab, Bitbucket, or Azure DevOps repository mentions `gh` or GitHub, Marek checks his remotes in the shell:

```
git remote -v
```

If the output lists a remote on github.com and he doesn't need it, he removes it. For a remote named `upstream`, the command is:

```
git remote remove upstream
```